Keeping a customer's current workspace while adding Enterprise Frontier Safeguards (EFS) is possible when the workspace isn't on Legacy zero data retention (Legacy ZDR). The platform makes the change with the Admin API, and the credential it uses must be one that can attach storage. This route is for workspaces that are already tied to a single customer's user profile, which Claude Platform calls linked workspaces.